`strict: true` on a tool turns on strict tool use, part of Claude structured outputs. A single request can include up to 256 tools with that setting, and this is the only explicit limit on schema complexity. Internal limits on compiled schema size apply separately. On Claude 5.5 and earlier models, some rules and limits are different.